**Which environment variables do I pass to `docker run` when each self-hosted Claude Managed Agents session gets its own container?**

Five: the session, work and environment IDs, the base URL, and the per-session secret. In the spawn script that `ant beta:worker poll --on-work` calls for each claimed work item, it looks like this:

```bash
ANTHROPIC_WORK_SECRET="$(jq -r '.secret // empty')"
export ANTHROPIC_WORK_SECRET
exec docker run --rm \
  -e ANTHROPIC_SESSION_ID -e ANTHROPIC_WORK_ID -e ANTHROPIC_ENVIRONMENT_ID \
  -e ANTHROPIC_BASE_URL -e ANTHROPIC_WORK_SECRET \
  my-sdk-worker-image
```

Order matters: the script must export `ANTHROPIC_WORK_SECRET` before launching, because the poller doesn't set it and the value comes from the work-item JSON on stdin. Here `my-sdk-worker-image` is your image, whose entrypoint runs the SDK's `EnvironmentWorker`. Leave `ANTHROPIC_ENVIRONMENT_KEY` off the list, since it grants access to every session in the environment.